**Q: Which Zoom Mail API call gives me the conversations in a mailbox rather than individual emails?**

The Zoom Mail API calls these email threads, and the call to use is:

```
GET /emails/mailboxes/{email}/threads
```

Its operation ID is `list_email_threads`, and its summary reads "List email threads from the mailbox". The Zoom Mail API reference in the Zoom plugin's rest-api skill (anthropics/knowledge-work-plugins) files it under the Threads tag, one of six operations there. The path is relative to the base URL `https://api.zoom.us/v2`.

Listing individual emails is a separate operation, `list_emails`, at `GET /emails/mailboxes/{email}/messages`. For either call, look up the exact scopes on the Zoom API Hub operation page before implementation, because scope names are defined per operation.